**Q: Our GCP project has no quota for the default model, and we haven't pinned anything. Claude Code will just fall back to something else, right?**

Don't count on that. On Google Cloud's Agent Platform (formerly Vertex AI), missing quota is a separate case from an unavailable model. When the default model isn't available, Claude Code shows a notice and uses another model for the session. When nothing is pinned and you have no quota for the default model, requests can fail. That continues until you either raise the quota or pin a model version. To pin, set an `ANTHROPIC_DEFAULT_*_MODEL` environment variable to a specific Agent Platform model ID:

```bash
export ANTHROPIC_DEFAULT_OPUS_MODEL='claude-opus-4-8'
```